**Q: Got `pause_turn` on a message thread. Do I send "continue" as a user message?**

No. Don't send a new `user` message while the turn is paused. On a message thread (Messages API beta, header `message-threads-2026-08-12`, where the server holds the conversation between requests), you resume with a continue request that points at the paused response's `id` and has an empty message list. The relevant fields of the request are:

```json
"messages": [],
"thread": {"type": "continue", "previous_message_id": "<paused response id>"}
```

Threads are best-effort, so this request can return a 404. If it does, replay: send the full conversation from your own copy in a new request with `"thread": {"type": "create"}`, and include the paused response in it.